A slide-deck generator for consulting firms treats any successful response as proof that a request went through the protected workspace. That check is unreliable. A Messages API request goes through whichever workspace its credential acts on, and one sent through the wrong workspace can succeed without Enterprise Frontier Safeguards (EFS).

The team, which offers EFS to its clients on Claude Platform, should instead trace each credential to its workspace:

| Credential | What sets the workspace |
| --- | --- |
| CLI sign-in | The active CLI profile |
| Federation token whose rule covers several workspaces | `workspace_id` in the federation token exchange |
| Credential for more than one workspace | The `anthropic-workspace-id` header |
| Developer API key for one workspace | The key's scope |

For each service that sends client traffic, the workspace found this way should be the one where EFS is on.